**Choosing a hosting option for Claude in Microsoft Foundry**

Microsoft Foundry offers Claude models under two hosting options, and you pick one while configuring a deployment, the model instance that your application calls through the API. Anthropic operates the service in both cases. What changes is the infrastructure on which inference runs: Azure's for "Hosted on Azure", and Anthropic's own for "Hosted on Anthropic".

Three questions settle the choice.

1. **Does the deployment have to use US Data Zone Standard?** Only Hosted on Azure supports that deployment type. It also supports Global Standard, whereas Hosted on Anthropic supports Global Standard alone.
2. **Is the model that you want offered on Azure?** Hosted on Azure carries some Opus, Sonnet and Haiku models. Hosted on Anthropic carries every Claude model that Microsoft Foundry makes available, so a model hosted only on Anthropic decides the matter.
3. **Do you depend on a feature available only when hosted on Anthropic?** If so, Hosted on Anthropic is the option recommended for that workload.

When neither an Anthropic-only model nor an Anthropic-only feature is needed, choose Hosted on Azure, which is the recommendation for most workloads.

One combination cannot be satisfied by a single deployment: a model hosted only on Anthropic together with US Data Zone Standard. A team in that position has to select a model that is hosted on Azure, or accept Global Standard.

Payment follows the same route for Claude usage in Foundry generally. Usage is billed in Claude Consumption Units through the Azure Marketplace, and you manage the cost through your Azure subscription.